For a team member to log in to Claude Code with a claude.ai account under an organization's plan, they need an invitation sent from the admin dashboard, and they need Claude Code installed. Before any invitations go out, the organization must have the plan itself. How it gets one depends on the plan: Claude for Enterprise goes through contacting sales, while Claude for Teams is obtained by subscribing directly.